**Watching files whose names are only known at run time**

Sometimes the files to monitor depend on what a script discovers, so they can't be written into a Claude Code configuration ahead of time. A hook can supply them later as absolute paths. One catch is that no watcher is running until at least one file has been named. That first name can come from a `FileChanged` matcher listing a file, or from the output of a `SessionStart` or `CwdChanged` hook. The output field that feeds this dynamic list for `FileChanged` is `watchPaths`.